The equipment group of the hiring-screener onboarding checklist, in Anthropic's Small Business plugin, lists tools, a laptop or tablet, uniforms, personal protective equipment (PPE) and a vehicle, all ordered with enough lead time that the new hire does not spend day one waiting. A neighboring group, people and schedule, records who the hire reports to, who they shadow in week one, the day-one schedule hour by hour, and introductions to everyone they will work with.